**When `/diff` runs in Claude Code**

`/diff`, the command from Claude Code's built-in `diff` mod, toggles a pane of the session's uncommitted changes. Its timing depends on the layout. From the first time the pane opens docked until the session ends, the command runs at once even while Claude is working, and the line it leaves in the transcript follows when the turn ends. Without the fullscreen layout, `/diff` waits for the turn to end. Docked in a terminal, the pane's header reads `/diff to close` when it has room and the prompt has the keyboard.